A hotel chain's concierge bot has a system prompt that grew to cover dozens of properties, policies and exceptions. Guests asking for the checkout time now wait while Claude reasons first, and the developer is considering routing simple questions elsewhere.

A large or complex system prompt can lead Claude to think more often than the developer wants. One fix is to state in the prompt when thinking is worthwhile:

```text
Thinking adds latency and should only be used when it will meaningfully improve
answer quality - typically for problems that require multistep reasoning. When in
doubt, respond directly.
```

The model matters before adding it, since effort can be the better control on some models. On Claude Fable 5.2, lowering the effort level should replace this prompt. On Claude Sonnet 5.6, `low` effort is the first thing to try.